A biotech founder, eager to see the statistics, tries to skip ahead before the description of the study treatment has been drafted. Claude shows an error and stops.

That stop is what Step 4 of the clinical-trial-protocol skill, in Anthropic's anthropics/healthcare GitHub repository, prescribes. Before doing any work, it tells Claude to read `waypoints/02_protocol_metadata.json` and verify that `step_3_status` is "completed", that `waypoints/02_protocol_foundation.md` (Sections 1-5) exists and that `waypoints/03_protocol_intervention.md` (Sections 6-7) exists. If Step 3 is not completed, Claude is to display this message and exit:

```
Error: Step 3 must be completed before Phase 4.
Phase 3 status: [current status]

Please complete Step 3 first to generate intervention details (Sections 6-7).
```

The founder needs to finish Step 3, which produces the intervention details, and then return to Step 4, where a passing check leads on to the sample size calculation.